**Q: I'm tracing the bookkeeping in the email-agent demo's Finance Email Tracker. Would a payment I receive show up in the category totals like a purchase does?**

It wouldn't. In this example TypeScript listener from the UI State and Components Specification (anthropics/claude-agent-sdk-demos), an expense is pushed to `state.expenses`, and its category's `total` grows by the amount while `count` grows by one. Income is pushed to `state.income` and leaves category totals alone.

Both kinds affect monthly totals, which are keyed by the date's first seven characters:

```typescript
const month = classification.date.substring(0, 7);
state.monthlyTotals[month].net =
  state.monthlyTotals[month].income - state.monthlyTotals[month].expenses;
```

`classification` is the AI-extracted result and `state` is the `financial_dashboard` UI state. The month's `net` is recomputed as income minus expenses. Each stored item sets `source` to `email.messageId`, identifying the email it came from.